**`data: "@./vision-example.jpg"` explained**

This YAML line belongs to a request made with `ant`, the command-line tool for the Claude API. Its `@` prefix auto-encodes binary files as base64, so the value is a local file path and not an encoded string. The line sits in the `base64` source of an image block, within the YAML given to `ant messages create`:

```bash
ant messages create <<'YAML'
model: claude-opus-5-6
max_tokens: 1024
messages:
  - role: user
    content:
      - type: image
        source:
          type: base64
          media_type: image/jpeg
          data: "@./vision-example.jpg"
      - type: text
        text: What is in the above image?
YAML
```